**Clangd LSP only handles .c and .cpp files, right? My headers are .hxx and my sources are .cc.**

No, your files are covered. The Clangd LSP plugin, which brings the clangd C/C++ language server into Claude Code, supports all common C and C++ file extensions according to its marketplace listing. The extensions that the listing names are .c, .h, .cpp, .cc, .cxx, .hpp and .hxx. That takes in the source extensions .c, .cpp, .cc and .cxx along with the header extensions .h, .hpp and .hxx, so a project that pairs .cc sources with .hxx headers falls within the named set.